**The Sonnet version with a single Bedrock gap**

One Sonnet model appears for background compaction (async compaction, beta) under both Microsoft Foundry hostings, Google Cloud (Google managed), Claude Platform on AWS, the Claude API and Amazon Bedrock (bedrock-runtime), yet not under Amazon Bedrock. A developer on AWS who wants it for summaries written during a live conversation has two listed options: bedrock-runtime, through the InvokeModel API, or Claude Platform on AWS. The model is Claude Sonnet 5.6.